A contracts manager with a small team has to decide which counterparties to write to after an acquisition. Some agreements restrict transfer but are absent from the purchase agreement's list of required consents, and others pass to the buyer on their own.

The integration-management skill in Anthropic's claude-for-legal corporate-legal plugin separates these into two tiers when run with `--contracts`. Tier 2, labeled "Material, consent required", holds contracts that have an assignment restriction but are not in the purchase agreement's Required Consents schedule. The recommended timeline is to obtain those consents within Day 90 of the post-closing workplan.

Tier 4, labeled "Auto-assign / no action", holds contracts that assign automatically or through an affiliate or successor provision. These are tracked only, so his team needs no outreach for them.